**How to size a Claude task budget from measured usage (Python)**

A task budget (beta, Messages API) tells Claude how many tokens it has for a whole agentic loop, meaning the series of requests in which it thinks, calls tools and reads results. Pick the number from data about your own workload, not from a guess or a fixed default.

**Step 1: Collect a baseline.** Choose a representative sample of tasks and run them with no `task_budget`. With the Anthropic Python SDK, each response reports its generated tokens:

```python
client = anthropic.Anthropic()

response = client.messages.create(
    model="claude-opus-5-6",
    max_tokens=4096,
    messages=[
        {"role": "user", "content": "Review the codebase and propose a refactor plan."}
    ],
)

print(response.usage.output_tokens)
```

**Step 2: Total each task.** The `usage.output_tokens` figure covers text, thinking and tool calls. Add it up over every request in the loop, then add the tokens of the tool results that you appended between requests. Record one total per task.

**Step 3: Take the 99th percentile.** That point in the per-task distribution is the recommended first budget.

**Step 4: Respect the floor.** Every supported model rejects a `task_budget.total` under 20,000 tokens with a 400 error, so a lower percentile figure has to be raised to 20,000.

**Step 5: Turn it on and observe.** Send the budget in `output_config.task_budget` through the Messages API, on a supported model such as Claude Opus 5.6, with the `task-budgets-2026-03-13` beta header. Watch how the model's behavior shifts, then move the budget up or down.